**`gateway.yaml` policies for a developer who bills two teams**

This `managed.policies` block for Claude apps gateway lets a member of `team-platform-and-data` use either team's model id, each of which maps to that team's Amazon Bedrock application inference profile under `models`. The pair's policy comes first, the two single-team policies follow, and `match: {}` is the catch-all at the end.

```yaml
managed:
  policies:
    - match: {groups: [team-platform-and-data]}
      cli: {availableModels: [platform-claude-opus-4-8, data-claude-opus-4-8], enforceAvailableModels: true}
    - match: {groups: [team-platform]}
      cli: {availableModels: [platform-claude-opus-4-8], enforceAvailableModels: true}
    - match: {groups: [team-data]}
      cli: {availableModels: [data-claude-opus-4-8], enforceAvailableModels: true}
    - match: {}
      cli: {availableModels: [claude-opus-4-8, claude-sonnet-4-6], enforceAvailableModels: true}
```